# Decision guide: Claude Code capabilities for an engineering role on Claude Enterprise

Custom roles on Claude Enterprise plans grant or restrict features for members whose role is set to "Custom." Claude Code is split across several capabilities, so an engineering role involves more than one choice. Each capability must also be enabled at the organization level before a role can grant it.

**Should these members use Claude Code at all?** Grant the Claude Code capability, which gives access to Claude Code.

**Do they want quicker model options?** Add Fast mode, which provides access to faster model options for Claude Code.

**Will they run sessions in the cloud?** Grant Claude Code cloud sessions. Leaving it off has two side effects: the members can't use Claude Code remote control, and they can't start fixes in Claude Security.

**Do they need to steer a session on their own computer from elsewhere?** Claude Code remote control lets them control those sessions from claude.ai/code or Claude Mobile. It requires Claude Code cloud sessions, so the two belong together.

**Is vulnerability work part of the job?** The Claude Security capability is for finding and fixing security vulnerabilities in code with Claude. If members are expected to start fixes there, cloud sessions must be on as well.

**Do they take on very large tasks?** Claude Code dynamic workflows let Claude carry a big engineering job, such as a migration, an audit, or a codebase-wide bug hunt, from start to finish in one session. Such runs can go on for hours and consume more tokens than a typical session, which is worth weighing before granting the capability to a large group.